Gamma, an AI-powered presentation platform, quickly shipped the new version of its app to production after its A/B test of Claude 3 Haiku produced a positive outcome. Co-founder Jon Noronha linked the change to the company's business results in Anthropic's customer story: "Claude has driven 30% improvement in user satisfaction, which has translated into a 20% improvement in our free-to-pay conversion rate."